**Parsing a `SKILL.md` file**

`SKILL.md` is the file that defines a skill in Agent Skills. It has two parts: YAML frontmatter between `---` delimiters, and a markdown body after the closing delimiter. A client (the agent or tool loading skills) parses it in three steps:

1. Find the opening `---` at the start of the file and the closing `---` after it.
2. Parse the YAML between them, extracting the required `name` and `description` along with any optional fields.
3. Take everything after the closing `---`, trimmed, as the skill's body content.